Take a click that works, a `type` that fails and a `screenshot` that never runs, all requested in one response by `claude-opus-5-6` through the Claude API's `computer_toolset_20260801`. The click is answered normally, for example with `OK`. The typing is answered with text explaining the problem, and the screenshot with exactly `Not executed: an earlier computer action in this turn failed.` Reading these results, the model can tell success, failure and skip apart and make a new plan next turn. The flag on both the failed and the skipped result is `is_error: true`.